Rosalind manages support at a company selling warehouse software. Its biggest customer says it will leave unless it receives a refund that current policy doesn't allow. Nobody on her team has the authority to approve one.

Cases like hers follow the Any → Leadership path in the customer-escalation skill of Anthropic's customer-support plugin. The escalation can come from any tier, usually L2 (senior support) or a manager, and goes to support leadership or the executive team. It applies when a high-revenue customer threatens churn (leaving), an SLA (service-level agreement) is breached on a critical account, a cross-functional decision is needed, an exception to policy is required, or there is PR or legal risk.

Rosalind has both a churn threat and a policy exception. Her escalation should give the full business context, the revenue at risk, what's been tried, the specific decision or action needed, and a deadline.